A project manager at an airline is scheduling the rollout of safeguards for a maintenance-documentation assistant that runs on Claude. She booked one engineer for an afternoon and now wonders who else must attend.

Enterprise Frontier Safeguards (EFS, in beta) on Claude Platform involves three roles. A cloud admin runs a setup file from the Claude Console, for Amazon S3 or Google Cloud Storage; it creates the bucket and a key and grants Anthropic access. An Organization Admin then works in the Claude Console to connect the bucket, enable EFS workspace by workspace and attach any key. After setup, the airline's reviewers review Safety Cases. Her schedule should account for all three roles.